Fixing a broken single sign-on (SSO) configuration in Claude or Claude Console requires someone who can sign in, which is impossible when all Owners and Admins are shut out. An organization on a Team plan, Enterprise plan or Console can have its ownership verified and get help regaining access, and then repair the configuration itself, for example by updating an expired certificate. That verification and help come from Anthropic Support, reached from the email address of an Owner or Primary Owner.